**Briefing: the Shutterstock plugin in the Claude Marketplace**

Shutterstock is one of the plugins listed in the Claude Marketplace on claude.com. Its page is at https://claude.com/marketplace/plugins/shutterstock, carries the tagline "Spark ideas with Shutterstock", and offers an "Add to Claude" link, which opens in a new tab, for adding the plugin to Claude.

*What it is for.* The listing describes the plugin in one sentence: "Search and download premium images, videos, music, and sound effects for any project — fast, simple, and ready to use." Two actions are named there, searching and downloading, and they apply to four kinds of media:

- images
- videos
- music
- sound effects

Two of these are visual and two are audio, so the plugin as described covers both pictures and sound. The words "premium", "fast", "simple" and "ready to use" are the listing's own characterization of the media and the plugin.

*What tools it names.* The page has a "Tools" heading with exactly one entry under it, `search`. The description mentions downloading as well as searching, but `search` is the only tool that the Shutterstock listing names.